`list`, `retrieve_metadata` and `delete` complete the `client.files` interface in the Anthropic Ruby SDK, next to `upload` and `download`. `list` enumerates files in the Claude Files API and works with `auto_paging_each` for iterating across pages. `retrieve_metadata` fetches the metadata of a file, and `delete` removes one. All are called without a beta header on SDK 1.64.0 or later.

```ruby
client.files.list.auto_paging_each do |file|
  puts file.id
end
```